**Q: Request has `computer_toolset_20260801`, bash and the text editor, on Claude Opus 4.8. Is ~4,500 the whole tool overhead?**

No. That figure covers only the computer use toolset's default member definitions and the tool use system prompt. The bash and text editor tools carry their own token costs. On Claude 4.7 and later models, including Claude Opus 4.8, the bash tool definition adds 325 input tokens and `text_editor_20250728` adds 974.

Browser use works the same way. The roughly 6,600 input tokens for `browser_toolset_20260801` with default members don't include the computer use tool, bash tool, text editor tool, or your own tools when you send them in the same request. Each has its own token cost.